**What stays and what goes when a conversation stops using async tools**

Past calls to `wait`, along with their results, don't need to be deleted from `messages` when a Claude Messages API conversation drops async tools. Mid-conversation tool changes are treated differently: a `tool_addition` or `tool_removal` block that points at that tool has to go. This applies after the async calls have been turned into ordinary calls, when the error's fix also requires taking the wait tool's entry out of `tools`.